The report template (`report-template.md`) of the initiating-coverage skill, part of the equity-research plugin in Anthropic's anthropics/financial-services GitHub repository, gives the structure of an equity research initiation report. For Growth Outlook, which covers pages 18-20, it lists four charts. The first is a revenue bridge showing drivers, drawn as a waterfall. The second is market share evolution as a line chart. The third is a product roadmap laid out as a timeline, and the fourth is geographic expansion shown as a map with a timeline.